**Release verification and auto-update failures in Claude Code**

Release verification is a check on a Claude Code update, and an update that fails it is not installed. Claude Code reports the version and the reason in `Release verification failed for Claude Code <version> (<reason>). The update was not installed.` A failed auto-update has its own message, `Auto-update failed · Run claude doctor`, which directs the user to this command:

```bash
claude doctor
```